**Seeing every spending cap from a PHP script**

Marta handles finance operations at a logistics company. Each month she copies the caps on Claude spending into a spreadsheet by hand, and she asks a developer whether the company's PHP reporting job could pull them instead.

The Anthropic PHP SDK can do this. Version 0.54.0, released on 2026-09-30, added support for the endpoint that lists spend limits. Spend limits themselves had entered the SDK's Admin API coverage one release earlier, in 0.53.0, on the same date, so a project pinned to 0.53.0 still lacks the list call.

The developer needs 0.54.0 or later. Newer releases extended the listing: 1.0.0 (2026-10-21) added a `workspace_id` filter and the `usage_tier` scope type, and 1.4.0 (2026-11-02) added generally available methods for analytics, spend limits and RBAC (role-based access control).